`mailchimp-ab-testing` is one of the skills in Mailchimp Skills – Automations.app, a plugin in the Claude marketplace. Its listing gives it two jobs. The first is to design a Mailchimp email experiment, either an A/B test or a multivariate one. The second is to interpret the result, which it is meant to do without overreacting to noisy opens or small samples.